A knitting app saved a sweater pattern that stopped in the middle of the sleeves. The save tool's Zod schema asked for a title and a string of instructions, and the input had both, so validation passed.

Matching a schema says nothing about completeness. A tool input cut short by `max_tokens` can still satisfy Zod. Code that streams the TypeScript SDK's beta tool runner therefore reads `stop_reason` on any turn containing a `tool_use` block and stops unless it is `tool_use` or `pause_turn`. On `@anthropic-ai/sdk` releases before 0.121.0, the runner executes that turn's tools anyway if the loop is not stopped.

```typescript
class TruncatedToolInput extends Error {}

// inside: for await (const messageStream of runner)
const message = await messageStream.finalMessage();
const hasToolUse = message.content.some((b) => b.type === "tool_use");
if (hasToolUse && message.stop_reason !== "tool_use" && message.stop_reason !== "pause_turn") {
  throw new TruncatedToolInput(`tool input cut off by ${message.stop_reason}`);
}
```